`encrypted_code_execution_result` is a result that can sit inside a `code_execution_tool_result` block, a Claude API response block that holds code execution output. It differs in one field name: it has `encrypted_stdout` instead of `stdout`. The enclosing block is possible when another tool in the request lists code execution in its `allowed_callers`, which `web_search_20260209` and later web search versions do by default.